**Keys in the permission prompt comment field**

Three keys act on the open comment field of a Claude Code permission prompt:

- `Enter` submits your answer with the comment, or with no comment when the field is empty.
- `Tab` closes the field and leaves the prompt unanswered. Press `Tab` again before answering to send what you typed.
- `Shift+Tab` closes the field the same way as `Tab` on a file prompt, such as Edit or Write.

Before v2.1.235, `Shift+Tab` inside the field approved the action for the rest of the session and discarded the comment.